Amira, Amira Learning's AI reading tutor, has drawn enthusiastic feedback from teachers about how it engages with students and adapts to their needs in real time, according to Anthropic's case study. Chief AI Scientist Ran Liu reported, "Teachers are amazed that Amira can understand and respond to their students appropriately. It makes students feel heard and provides excellent modeling of responses."